Why did one helper merge part-time and full-time postings from the same employer? A developer at a job board asks this after an agent-run cleanup of duplicate ads, and he wants the exact instructions that helper was handed.

The cleanup was a dynamic workflow run in Claude Managed Agents (beta), in which the agent writes a workflow that gives pieces of the work to threads. A thread is a context-isolated event stream with its own conversation history. Two things the workflow gave a thread are readable through the API:

- **Its system prompt:** if the workflow defined the agent, look at `system` on the thread's `agent`.
- **Its first input:** this is an `agent.thread_message_received` event, found on that thread's own stream.

He can read both for the helper in question and see how it was told to treat duplicates. The workflow text itself is not returned by the API.